Luis is moving a hotel concierge bot from Claude's Text Completions API to the Messages API and isn't sure where its standing instructions belong. Those instructions form the system prompt, and the two APIs place it differently. According to the evaluation answers in the Claude Cookbook guide "Retrieval augmented generation" (July 2, 2024), the Text Completions API takes it inside the prompt text, ahead of the first "\n\nHuman:" turn:

```
You are a concierge for a seaside hotel.\n\nHuman: Where can I rent a bike?\n\nAssistant:
```

The Messages API instead takes the system prompt in a separate `system` parameter of the request. For the migration, Luis cuts "You are a concierge for a seaside hotel." out of the prompt string and passes it as the value of `system`.